**The tools behind market questions**

Amara writes a weekly newsletter about crypto markets for hobby investors. She is deciding whether Claude could help her gather figures on what is traded and how it has been moving, and she wants to see the tools by name first.

Six tools in the Revolut X plugin for Claude deal with market data:

```
revx_get_currencies
revx_get_pairs
revx_get_tickers
revx_get_candles
revx_get_order_book
revx_get_all_trades
```

The plugin's listing in the Claude marketplace says Claude can read the live market catalog, tickers, candles, order-book depth and public trades. Judging by their names, `revx_get_currencies` and `revx_get_pairs` fit the catalog, `revx_get_tickers` and `revx_get_candles` fit tickers and candles, `revx_get_order_book` fits order-book depth, and `revx_get_all_trades` fits public trades. These are reading tools, and the Revolut X plugin does not place, replace or cancel orders.